MCP tunnels answer a specific network constraint: traffic coming in from Anthropic's IP addresses can't be allowed. A tunnel still gives Claude a path to a private Model Context Protocol (MCP) server under that constraint, since its connections originate inside your network and the firewall needs no inbound rules. The feature is available to Claude Enterprise organizations and is in research preview on Claude Platform.